All or none is the rule for thinking blocks that sit directly next to each other inside one turn of a Claude API conversation. If a turn opens with two `thinking` blocks back to back, sending just the second one is not a permitted trim, since preserved thinking checks the pair together. The grouping applies only where no other block separates them. Developers need to confirm this in their own trimming code, because the `prefix_diff.py` script does not look for it.